# From token response to account lookup

Once a back end has traded its one-time code at the Sign in with Claude token endpoint, it holds a JSON response and still has no verified user. (Signing in with Claude is a Beta Service; endpoints, parameters and behavior can change.)

```json
{
  "access_token": "EXAMPLE_ACCESS_TOKEN",
  "token_type": "Bearer",
  "expires_in": 3600,
  "id_token": "EXAMPLE_ID_TOKEN",
  "scope": "openid email"
}
```

Only `id_token` matters for sign-in, and `access_token` isn't needed. The ID token is a JSON Web Token (JWT): a set of facts about the user, called claims, that Anthropic signs. None of those claims may be used until the token is validated.

Validation begins with the signature, for which a JWT library needs two inputs. The first is Anthropic's public keys, located at the `jwks_uri` given in the discovery document. The second is one permitted algorithm: ES256, or RS256 if the app was switched to it. Allowing everything that the discovery document lists is a mistake. The `iss`, `aud`, `exp` and `nonce` claims must pass their checks as well.

A validated token can then be matched to an account. The key for that search is the `sub` claim rather than the email address, and an account that already holds the `sub` belongs to a returning user, for whom the app starts its own session.

Email matters only when the `sub` is unfamiliar. The app then looks for an existing account with the same address, which spares the user a second account. This is possible only if the app requested the `email` scope, visible in the `scope` field above. The app next consults `email_verified` to decide how to proceed. That claim is either `true` or absent, so the code tests for those two cases.